Posts on a Padlet board can carry image, video, audio, and document attachments. A user who wants to find something on a board or get a summary of it can have Claude read, search, and summarize the board's content, with AI analysis of those attachments included. This capability belongs to the Padlet connector in the Claude marketplace, whose tool list contains `analyze_post_attachments`.